A junior programmer watches a senior colleague get good results from a coding agent with prompt after prompt, and she wonders whether that ability is a talent or something she can learn.

According to the author of "A field guide to Claude Fable 5," the best agentic coders have relatively few unknowns, meaning few gaps between what they give Claude and the reality of the work. They know in detail what they want, and they are deeply in sync with both the codebase and the model's behaviors. The author notes that they also assume unknowns exist.

The author's claim is that "in many ways, reducing and planning for your unknowns is the skill of agentic coding," and that a person can improve at it by working with Claude. For the junior programmer, this means narrowing what she doesn't know while still planning for gaps to remain.